**Four wrong assumptions about Managed Agents vault credentials**

Vaults in Claude Managed Agents (beta) store third-party credentials that sessions reference by ID. Each belief below sounds reasonable and leads to a bug.

*"The create call succeeded, so the secret is good."* A successful create says nothing about whether the value works. The vault keeps what you sent, and validation first happens at session runtime. A mistyped key appears then as an authentication or downstream error. That error is emitted, but it doesn't stop the session from continuing.

*"Any tool that reads an environment variable can use an `environment_variable` credential."* The sandbox holds an opaque placeholder, and the real secret is inserted only at egress. A client that derives a request signature from the secret, as AWS SigV4 does, signs with the placeholder and produces an invalid signature. A client that inspects the key's format on startup might refuse the placeholder.

*"A partial `injection_location` means the same thing everywhere."* This object has two booleans, `header` and `body`, that select which request parts receive the secret. During creation, a field missing from the object resolves to `false`, so `{"header": true}` yields a header-only credential. During an update, only the fields you send change: `{"body": false}` switches off body substitution while `header` keeps its current value.

*"I can rename the variable later."* A credential's key is fixed once created. That key is `secret_name` for environment variable credentials and `mcp_server_url` for MCP credentials. Moving from `NOTION_KEY` to `NOTION_API_KEY`, or pointing at a new MCP server URL, requires archiving the old credential and creating a replacement.